**Q: Once console sign-in is on for Claude for Microsoft 365, what do I hand out to users? I was hoping the add-in could reuse the helper script we have for Claude Desktop.**

It can't. The add-in isn't able to use Claude Desktop's helper script or its other sign-ins. What members need depends on your provider:

| Provider | Credential |
|---|---|
| Gateway | A gateway token |
| Foundry | A Foundry API key |
| Vertex AI | A Google client ID and secret |
| Bedrock | None |

There is one exception for Foundry and gateways. Where Microsoft sign-in is set up and available, members need no token or key, because the add-in connects with the work account that's signed in to Office.